Priya maintains inventory software for a chain of bike shops, and she has connected Claude to it through an MCP server, a program that offers tools Claude can call. Her stock lookup function is full of careful comments, including one explaining that it skips items in transit. Claude still tells shop staff that incoming parts don't exist, and she wonders why her comments are being ignored.

Claude can call MCP tools, but it never sees the code those tools run. It reads only each tool's name, description, and inputs. From those alone it chooses a tool and decides what values to give it. A comment inside the function's code is invisible to Claude. Priya needs to move the fact about in-transit items into the tool's description, and put anything about the expected values into the descriptions of the inputs.